**Faster starts and continued responses for Claude agents**

A long-running agent on the Messages API can get its first token sooner by transmitting just the new messages with every request, a gain that matters most in lengthy conversations. The feature that allows this is message threads. When a long Claude response has stopped and the application wants it picked up at that spot, a resumption token makes this possible through the feature named Resumable Messages.